After a successful release check in Claude Code, QA engineer Daniel wants to repeat it next month. He is unsure what exactly he would be keeping: the helper, the instructions, the group or the whole sequence.

That depends on which Claude Code mechanism he uses. A subagent is a worker Claude spawns, and the worker definition is the repeatable part. A skill is a set of instructions Claude follows, so the instructions are what carry over. An agent team is a lead agent supervising peer sessions, and its team definition can be reused. A dynamic workflow is a script the runtime executes, and what repeats is the orchestration itself.

Daniel cares about the full sequence of who runs what and when, so a workflow fits. He has Claude write one for the release check. On Pro, he would first turn on Dynamic workflows in `/config`.